"Doesn't the tool lock itself?" asks a developer at a comic-publishing platform, where editors often merge agent changes back to back.

Only in a narrow case. `ant apply`, the `ant` CLI command that syncs Claude API resources with files, stops a second run only when the same user runs both on the same machine with the same lockfile (`claude-lock.json`). Runs that differ in any of the three aren't covered, so the pipeline has to make sure that one apply runs at a time.

In GitHub Actions, two settings work together:

```yaml
jobs:
  apply:
    runs-on: ubuntu-latest
    concurrency: ant-apply
    steps:
      - uses: actions/checkout@v5
        with:
          ref: main
```

`concurrency: ant-apply` makes a later run wait its turn. `ref: main` checks out the tip of `main`, so the queued run starts from the lockfile commit that the previous run pushed.